**A coworker told me to put Claude Code in `default` mode, but I only see something called "Manual". Was `default` removed?**

It wasn't removed, and you've already found it. Manual is the label that Claude Code displays for the `default` permission mode, where a permission mode means the baseline approval behavior for a session. You'll see that label in the CLI, in both the VS Code and JetBrains extensions, and in the desktop app. The two names also line up when you supply the mode as a value: Claude Code accepts `manual` as an alias for `default`, so either word selects the same mode. Picking Manual does what your coworker asked.